**Will `ant apply .` choke on my README and CI config?**

*My repo is full of Markdown and YAML that has nothing to do with agents, and I'm nervous about running it at the root.*

Those files get skipped. `ant apply`, the `ant` CLI command that creates Claude API resources from files, infers a file's kind from a top-level `type` field, its directory, or its name prefix. During a directory walk, anything matching none of the three is ignored.

Naming such a file on the command line changes the outcome. An unmatched Markdown file that you name is handled as an agent, so naming your README would have it read as one. An unmatched YAML or JSON file that you name produces an error.